**Authenticating a request that archives a Bedrock session**

AWS credentials authenticate the example call that archives a Managed Agents session on Amazon Bedrock through the beta Archive Session endpoint of the Claude API. The variables `$AWS_ACCESS_KEY_ID` and `$AWS_SECRET_ACCESS_KEY` go to curl's `--user` option, while `$AWS_SESSION_TOKEN` travels in a header:

```bash
--user "$AWS_ACCESS_KEY_ID:$AWS_SECRET_ACCESS_KEY" \
-H "x-amz-security-token: $AWS_SESSION_TOKEN" \
--aws-sigv4 "aws:amz:$AWS_REGION:bedrock"
```

The last option tells curl to sign the request for the `bedrock` service in `$AWS_REGION`. That signing scheme is AWS Signature Version 4.